A cancer biologist trains her single-cell batch correction model on a Friday afternoon and has to close the session. She would like to pick up on Monday without training again.

Anthropic's bio-research plugin covers this in `scrna_integration.md`, a reference of its scvi-tools skill, as the last step of the workflow for scVI, the unsupervised integration model:

```python
# Save model for later use
model.save("scvi_model/")

# Load model
model = scvi.model.SCVI.load("scvi_model/", adata=adata)
```

Before leaving, she calls `save` on the trained model with the path `scvi_model/`. On Monday she calls `scvi.model.SCVI.load` with the same path. The load call in the reference also takes the AnnData object, the `adata` variable that holds her dataset, through the `adata` argument. She therefore needs that object available in the new session when she reloads the model.